**How to count tokens for Claude Opus 5.5 on Amazon Bedrock with curl**

Claude's Token Count API (the `count_tokens` endpoint in the beta Messages API) reports how many tokens a Message contains, including tools, images and documents, without creating the Message. On Amazon Bedrock the call comes together in four steps.

1. Point the POST at `https://bedrock-mantle.$AWS_REGION.api.aws/anthropic/v1/messages/count_tokens`. The path includes `/anthropic` before `/v1`.
2. Sign the request with AWS SigV4, the AWS request-signing scheme. Curl takes `--aws-sigv4 "aws:amz:$AWS_REGION:bedrock-mantle"`, your access key ID and secret key through `--user`, and your session token in the `x-amz-security-token` header.
3. Add the headers `Content-Type: application/json` and `anthropic-version: 2026-10-21`.
4. Write the model ID in its Bedrock form, `anthropic.claude-opus-5-5`. Claude Platform on AWS, Google Cloud (Anthropic managed) and Microsoft Foundry use `claude-opus-5-5` with no prefix.

```bash
curl https://bedrock-mantle.$AWS_REGION.api.aws/anthropic/v1/messages/count_tokens \
    -H 'Content-Type: application/json' \
    -H 'anthropic-version: 2026-10-21' \
    --aws-sigv4 "aws:amz:$AWS_REGION:bedrock-mantle" \
    --user "$AWS_ACCESS_KEY_ID:$AWS_SECRET_ACCESS_KEY" \
    -H "x-amz-security-token: $AWS_SESSION_TOKEN" \
    -d '{
          "messages": [{"content": "Hello, world", "role": "user"}],
          "model": "anthropic.claude-opus-5-5"
        }'
```

A successful call returns HTTP 200 with a small JSON object. The following one illustrates the shape, and your own numbers depend on what you send:

```json
{
  "context_management": {
    "original_input_tokens": 0
  },
  "input_tokens": 2095
}
```

Read `input_tokens` for the total across messages, system prompt and tools. The nested `original_input_tokens` value is the count before context management was applied, and `context_management` itself can be `null`.